A platform engineer at a game studio has finished building dashboards to show how the studio uses its AI coding tool. He opens them the next morning and every panel is empty.

For Claude Code metrics that do not appear in Prometheus or Grafana after setup, the troubleshooting guide in Anthropic's anthropics/claude-code-monitoring-guide repository puts one check first: verify that telemetry is enabled. Telemetry here means the usage metrics Claude Code sends out for collection. The guide gives this command:

```bash
export CLAUDE_CODE_ENABLE_TELEMETRY=1
```

The environment variable is `CLAUDE_CODE_ENABLE_TELEMETRY`, and the value it should hold is 1. Only after this step does the guide move on to testing with console output, checking that the OTLP endpoint is accessible and confirming the other required environment variables.